Planning a rollout of Enterprise Frontier Safeguards (EFS) to your own customers raises two practical questions: which of them can receive EFS, and what count of user profiles will cover them. One attribute answers both, separately for every offering you run. A company with two offerings may therefore get two different sets of answers. That attribute is whether the offering is classified as promptable or non-promptable.